**What must my MCP tool return so a Claude Code hook acts on it?**

*I'm writing the server side of an `mcp_tool` hook. My tool currently returns a friendly sentence followed by some JSON. Is that enough to stop an action?*

Drop the sentence. An MCP tool hook (`"type": "mcp_tool"`) calls a tool on a configured MCP server, and Claude Code reads a decision from the result in one specific shape: a single text content item that contains only a hook JSON output object. That requirement applies both when you want to block an action and when you want to add context for Claude. Return one text item, and make its whole text the JSON object, with no explanation before or after it.